**Briefing: statements the supplier-quote-request skill rules out**

The supplier-quote-request skill in the Claude for Manufacturing plugin drafts supplier emails, tracks responses and compares bids for a buyer. Several of its instructions to Claude concern things that must go unsaid, some to suppliers and some to the buyer.

**To a late supplier.** A chase draft, the follow-up written for a supplier past its due date, reveals nothing about other bids, not even their existence. It contains no other supplier's name, no price and no count of bids received. Three phrases are excluded by name: "you are the last to respond", "we will decide with the bids we have" and "this is competitive". The deadline and the package supply the only pressure, and the outbound check that screens supplier-facing text runs on every chase block. When a buyer asks to disclose where a competitor landed, the draft comes back without it, along with one sentence giving the reason.

**To the buyer, about tracking.** If the Open work page, where event history is stored, cannot be written, the reply never claims that the event is being tracked. It reports the failure and its reason in a single line and asks the buyer to paste the table back next time. This is possible because every run prints the table regardless. Lacking both a stored block and a pasted table, Claude is told to ask what was sent, to whom and when, and never to rebuild a send history.

**To the buyer, about closure.** The skill does not treat an event as ended because a supplier went quiet, a due date passed or most bids came in. Until the buyer closes it or records a decision, the event is open, and each run reports the computed number of responses against the number sent and names the suppliers still outstanding.